A podcast producer records interviews over Zoom and wants her editing pipeline to fetch each file automatically. She needs to know which signal tells her that the file can actually be fetched.

The Zoom plugin, a partner-built Claude plugin in Anthropic's knowledge-work-plugins GitHub repository, answers this in its WebSockets event reference. The event she needs is `recording.completed`, which is triggered when a cloud recording has been processed and is ready for download. The reference lists `recording.stopped` separately: that event fires when cloud recording stops, whether paused or ended, and its description says nothing about the file being ready. Her download step therefore belongs on the completed event, as in the reference's own handler:

```javascript
'recording.completed': (payload) => {
  console.log(`Recording ready: ${payload.object.topic}`);
  downloadRecordings(payload.object.recording_files);
},
```